Amara's reporting script ran fine until her administrator began masking the `api_key` URL parameter. Now some calls fail with a 400, and the failing URLs all have a semicolon next to the key.

The error comes from the self-hosted Agent Proxy. With query redaction on (`SELF_HOSTED_AGENT_PROXY_REDACT_QUERY_KEYS`), the proxy answers 400 to a query that has a raw `;` or `#` beside a listed parameter. The fix is on the client side: the tool should send `;` as `%3B` and `#` as `%23`.

```text
Answered with 400:  ?api_key=abc;def
Encoded:            ?api_key=abc%3Bdef
```

A second cause produces the same status. The proxy answers 400 to a broken percent escape in any parameter's name, or in the value of a listed parameter. Amara should have her script percent-encode names and values correctly before it sends them.